A few weeks ago, Ingrid, a podcast producer, was in a hurry when Claude's recurring show-notes job asked to create a file in Google Drive. She tapped the broadest option to make the prompt go away. Now files appear after each run with no question asked, and she wants the prompt back.

The option she chose was **Allow for all scheduled runs**. When it's selected during a Claude scheduled task, later runs can use that Google Drive tool without asking.

Undoing it takes three steps inside the task itself. Ingrid opens the scheduled task, sets its approval mode to **Manual**, and removes any approval listed under **Always allowed**. The next time Claude asks to make a Drive change, she can select **Allow once**, which approves only that change, and Claude asks again next time.